`GET /v1/organizations/invites` is the List Invites endpoint of the Claude API. A call to it lists the invites of the organization. The full URL is `https://api.anthropic.com/v1/organizations/invites`, and the HTTP method is GET. All of its query parameters are optional, so the bare URL is a complete request target:

```bash
curl https://api.anthropic.com/v1/organizations/invites \
    -H 'anthropic-version: 2026-10-21' \
    -H "Authorization: Bearer $ANTHROPIC_API_KEY"
```